# Comparing the ingest routes of fetch-reference.js in anthropics/healthcare

`fetch-reference.js` loads reference data for the fraud-detection skill in Anthropic's anthropics/healthcare repository. Three routes end in the same `reference.duckdb` database, while policy PDFs are handled outside it.

| Kind | Input | Steps | Result |
|---|---|---|---|
| `cms-catalog` | A data.cms.gov DCAT entry with a clean CSV | Resolve the URL from data.json, download with curl, load with `ingestCsv()`, which has an iconv fallback | A table, with the temporary CSV deleted |
| `csv`, `zip` or `mcd-coverage` with `ingest:` | A clean-header CSV after fetch or unzip | `ingestLocalCsv()` | A table, with the raw files kept |
| `zip` with `preprocess:` | Fixed-width or otherwise non-CSV data | `preprocess(dir)` writes a clean headered CSV first, then `ingest:` reads it normally | A table |
| `pdf` | Policy prose such as the NCCI manual or an MLN article | curl, then `pdftotext -layout` | `policy/<name>.txt` and no table |

The statement that `ingestLocalCsv()` runs is:

```
CREATE TABLE AS SELECT * FROM read_csv(glob, …opts)
```

The `aoc` table shows the preprocess route in use. Its file is fixed-width with no delimiter, so `fixedWidthToCsv()` converts it to `aoc.csv`, and a plain `read_csv` loads the result.

What separates the PDF route from the others is the key. The database holds only keyed tables that detectors join against (HCPCS, NPI, ICD-10, county and the like). Un-keyed prose stays in `policy/*.{pdf,txt}` for adjudicate prompts to cite by name.

Raw source files such as CSVs and unzipped TXTs sit beside the database and are never deleted. The skill treats them as an audit trail on which nothing depends.